# Annotated trace: four turns through a Claude Fable 5.1 fallback

This illustrative trace follows one Claude API conversation that replays `thinking` blocks, with `prefix_mismatch_behavior` set to `"drop_block"`. Each replayed block faces a model check (can this model read it?) and then a prefix check (is the conversation before it unchanged?). Two preserved-thinking migration tools supply the readings: `prefix_diff.py` compares pairs of requests, and the probe measures what the API drops.

**Turns 1 and 2, Claude Fable 5.1.** The history only grows, and no blocks are dropped.

**Turn 3, an older model that cannot read Fable 5.1's blocks.** The router falls back and adds "Running in fallback mode" to `system`. The response carries `model_binding_mismatch` entries and nothing else. `prefix_diff.py` notes the changed `model` field as `model_switch=A->B`, a label that is never a MISMATCH. The probe prints `model_drops=N` for this turn and counts it in the conversation's `model_drop_turns`, separately from prefix breaks.

**Turn 4, Fable 5.1 again.** The banner is still in `system`, so Fable 5.1 receives blocks that were minted under the original text, and this turn reports `system_rerendered`. A prompt chosen by which model answered last fails the same way, and a tool list chosen that way reports `tool_set_changed` or `tool_schema_changed`.

**Verdict.** Turn 4 is a harness bug, because something before the blocks was edited. Turn 3 is not: it is "reasoning lost by routing", reported as conversations and turns affected next to the prefix-break count. The product owner then picks between two routing policies. One keeps each conversation on the model that produced its reasoning and changes models only at conversation boundaries. The other uses the older model on such turns and accepts that they run without the newer reasoning. Neither policy touches the history.